Claude's multilingual support, the ability to process and generate text in most world languages, has stable status on seven platforms. These are the Claude API, Amazon Bedrock, Amazon Bedrock (bedrock-runtime), Claude Platform on AWS, Claude Models on Google Cloud (Anthropic managed), Claude Models on Google Cloud (Google managed) and Microsoft Foundry. None of the seven lists the capability as beta. The Messages API offers it with all Claude models on each of these platforms.